Structured outputs in the Claude Agent SDK let a developer define a JSON Schema and receive validated JSON in that shape when the agent finishes. The feature works with multi-step tool use. The agent decides on its own which tools a task calls for, runs them, and combines what they return into a single structured response that matches the schema. The schema goes to `query()` through `outputFormat` in TypeScript or `output_format` in Python, and the data arrives in the `structured_output` field of the result message. If validation does not succeed within the retry limit, the run ends with an error instead of structured data.